`limit` sets the page size on the Compliance API's remote session messages endpoint, which serves Claude Enterprise organizations. It defaults to 100 and accepts at most 1,000. Messages come oldest first unless you pass `order=desc`.

```bash
curl --fail-with-body -sS -G \
  "https://api.anthropic.com/v1/compliance/apps/sessions/remote/cse_01WpQrStUvXyZaBcDeFgHjK6/messages" \
  -H "x-api-key: $ANTHROPIC_COMPLIANCE_ACCESS_KEY" \
  -H "anthropic-version: 2026-10-21" \
  --data-urlencode "order=desc" \
  --data-urlencode "limit=1000"
```

A page may hold fewer messages than `limit` because the response reached its size limit. Continue with the `page`/`next_page` scheme until `next_page` is `null`.